**Q: What breaks if I move from Claude Opus 5 to Claude Opus 5.5?**

There are four breaking changes on Claude Opus 5.5:

1. Thinking can't be disabled. Effort is the only control over it, and the default effort is `medium`.
2. Forced `tool_choice`, meaning a request that requires the model to call a tool, returns a 400 error.
3. Thinking blocks are tied to the model and the conversation that produced them.
4. Computer use needs the `computer_toolset_20260801` toolset.

Search your code for `thinking: {type: "disabled"}`, forced tool choice and older computer use tool versions before switching. The context window (1M), output limit (128K) and tokenizer are the same as on Claude Opus 5.